**API key or Microsoft Entra ID for Foundry calls**

Two kinds of credential work between a self-hosted Claude Managed Agents server and Microsoft Foundry, and the server's environment chooses between them. For a Microsoft Entra ID token, leave the key variable out. For a Foundry API key, define `ANTHROPIC_FOUNDRY_API_KEY`. A Kubernetes install keeps the key in the Secret named `cma-server-upstream`, while a Compose stack passes the variable through to the server. Check your server values file first: `earlierNames: true` there means that the Secret goes by another name.